**Responsibility map: who does what with Claude Platform user profiles**

Three parties are involved when outside customers use Claude through your product: your platform, Anthropic and the end customer. A user profile is the record that lets Anthropic tell that customer's requests apart from others under your organization.

**Your platform**
- Creates one user profile per end customer, a single time.
- Sends the profile's ID on every request made for that customer, which is how those requests are attributed.
- Supplies whatever details about the customer the profile holds.
- Has terms in place before offering end customers zero data retention (ZDR) in promptable offerings on certain models. Offering any model with standard data retention doesn't need the ZDR terms.

**Anthropic**
- Assigns the `uprof_` ID, which is opaque and carries none of the details you provided.
- Sets any program status or enforcement status on the profile. These statuses and your details are the whole content of a profile, and conversation content is not included.
- Answers, through your account team, whether the ZDR terms apply to the models you offer and by what date to set up user profiles.

**The end customer**
- Owns its approval for an Anthropic program such as the Cyber Verification Program. The approval belongs to that customer, not to your platform.

The roles meet when an approved customer wants to use its program through your product. The approval is the customer's, but a user profile is required for that use, so your platform creates the profile and sends its ID on the customer's requests.